**I assumed my Claude data export would contain full copies of the artifacts I built. Is that how it works?**

No. A Claude data export gives you a list of artifacts with a link to each. The list can also carry details such as title, description, type, dates, view counts, and how many people each artifact is shared with.

The artifact content stays out: the export excludes artifacts' text, files, saved data, comments, and earlier versions, along with any files uploaded to artifacts. One item is in transition. Anthropic is removing artifacts' saved data from exports, and until that change reaches your account, your export may still include it.